A list of conversion-tracking gaps to fix, together with a grade for tracking across ad platforms, Google Analytics 4 (GA4), Tag Manager and the Meta Pixel, is the output of one audit in Adspirer's Claude plugin, Adspirer Marketing Analytics. The audit is read-only. Users start it with this command:

```
/tracking-audit
```